# Questions Before Approving a Claude API Budget

Prices here are Anthropic's listed rates in USD per million tokens (MTok). Cache writes and hits refer to storing and reading a prompt prefix in the prompt cache.

**Will Claude Sonnet 5 get more expensive in September 2026?**
No. At launch, $2 input and $10 output per MTok was described as introductory pricing lasting through August 31, 2026. That is now the standard price, and the move to $3/$15 once set for September 1, 2026 will not occur.

**Can any team budget for Claude Mythos 5.2?**
Access is restricted. Mythos 5.2, like Mythos 5.1 and Mythos 5, is open only to organizations that Anthropic has verified through a verification program such as the Cyber Verification Program. The request is an application to the program covering the organization's use case.

**Is Claude Mythos 5.2 priced above Claude Fable 5.2?**
Their rates match: $8 for base input, $10 for 5-minute cache writes, $16 for 1-hour cache writes, $0.20 for cache hits and $40 for output.

**What does Claude Haiku 4.5 cost?**
Base input is $1 and output is $5. Cache writes run $1.25 for the 5-minute cache and $2 for the 1-hour cache, and a cache hit is $0.10.

**Is a retired model gone everywhere?**
It may continue on other cloud platforms. Amazon Bedrock (`bedrock-runtime`) still carries Claude Sonnet 4.5. Claude Models on Google Cloud (Google managed) still carries Claude Sonnet 4, Claude Opus 4 and Claude Opus 4.1, and Opus 4.1 is on Bedrock as well.